**A checklist item for organizations with a commitment**

Add a line for separate capacity planning to your migration checklist if your organization holds a commitment and currently runs Claude Opus 4.8, 4.7, 4.6, 4.5 or 4.1. Workloads that switch their model ID to `claude-opus-5-6` land on a model where that arrangement doesn't apply. The reason is that Claude Opus 5.6 has no support for Priority Tier.